More than 200 documents is the point at which Claude is instructed to warn the user that a batch review will take a while, and to offer a materiality-filtered subset as a starting point. The count is checked while confirming where the files are: a list of files, a Google Drive folder, a local folder, or a VDR MCP (Box, Datasite, iManage). This check, along with confirming the column schema and the output, makes up Step 0 of the corporate-legal plugin's tabular-review skill in Anthropic's claude-for-legal repository.